**curl one-liner for downloading a file from the Claude API?**

*Got an API key and a file ID. Just need the command.*

With the key in `ANTHROPIC_API_KEY` and the file's ID in `FILE_ID`, run:

```bash
curl https://api.anthropic.com/v1/files/$FILE_ID/content \
    -H 'anthropic-version: 2026-10-21' \
    -H "Authorization: Bearer $ANTHROPIC_API_KEY"
```

This calls the Claude API's Download File endpoint, `GET /v1/files/{file_id}/content`, at `api.anthropic.com`. The key travels as a bearer token in the `Authorization` header, and `anthropic-version` is set to `2026-10-21`. It works only for files a tool generated, such as code execution output. A file with `downloadable: false` gives HTTP 400 `file_not_downloadable`, and one past its `expires_at` gives HTTP 404 `file_expired`.